**Q: If a team decides not to fix something, I figure the reg-gap-analysis skill in claude-for-legal's AI Governance plugin just leaves it out of the remediation plan. Same for things already handled. True?**

Neither is left out. The plan has a section titled "Accepted gaps (risk accepted, not fixing)," and any gap listed there must carry a documented rationale and record who accepted the risk. The skill's reasoning is that "Documenting accepted risk is better governance than leaving it unaddressed silently." Requirements the company already meets, meaning those whose gap was rated None, go in a separate "Already compliant" list. The skill treats that list as useful context for the legal or executive summary of where the company actually stands.